When a Claude Code shortcut must work regardless of the terminal, build it on `ctrl` or `meta` (Option on macOS, Alt on Windows and Linux). The reason is that most terminals never send the Super modifier, and without that report Claude Code cannot detect the Command, Windows or Super key. A binding written with `cmd`, `command`, `super` or `win` in `~/.claude/keybindings.json` therefore depends on a terminal that does report Super, such as one with Kitty keyboard protocol support or xterm's `modifyOtherKeys` mode.